The Claude Academy course "Claude with Amazon Bedrock" has a stated audience: developers who want to add AI features to their apps. It teaches those developers to use Claude models through the AWS Bedrock API, and it expects them to arrive with Python proficiency, basic JSON knowledge, and an AWS account with Bedrock access.